An on-call engineer at a media startup gets a ticket: an editor uploaded a clip for transcription and the page showed a timeout error. The server logs, checked a little later, record the same request as successful. She has to decide whether the transcription failed.

The `scribe` skill in the Zoom plugin for Claude describes this pattern for fast mode, the synchronous single-file call in Zoom AI Services Scribe. It says to treat a frontend `504` plus a backend `200` as "a browser/edge timeout race, not an automatic transcription failure." Hosted browser flows can time out before the upstream response returns, so the browser can report an error while the backend goes on to finish.

The skill reported this on some ~59.2 MB browser requests in a deployed sample. For hosted UIs, it prefers an async request/polling wrapper around fast mode.